A consultant keeps one project per client. From a conversation outside any project, she asks Claude to find the pricing discussion for a hotel client, and nothing turns up, although she can see the chat on her laptop.

Claude Desktop on third-party (3P) scopes Claude's search of other sessions by project. Outside a project, Claude finds only chats and tasks that are in no project. Inside a project, it finds only that project's chats and tasks. She should open a chat or task in the hotel project and ask again.

Some sessions sit outside the search entirely: scheduled runs, project chats (where Claude starts a thread for each piece of work), and their threads. Claude can't search from these sessions, and the search doesn't find them. The search itself needs Claude Desktop 19.56994.0 or later.